`ANTHROPIC_ENVIRONMENT_KEY` is read once and used three times in Anthropic's sample Python webhook handler for self-hosted Claude Managed Agents workers (beta). The client takes it as `auth_token`:

```python
environment_key = os.environ["ANTHROPIC_ENVIRONMENT_KEY"]
environment_id = os.environ["ANTHROPIC_ENVIRONMENT_ID"]
client = anthropic.AsyncAnthropic(
    auth_token=environment_key,
)
```

`client.beta.environments.work.poller()` and `handle_item()` then each receive the same value as `environment_key`. Those two calls also take the value of `ANTHROPIC_ENVIRONMENT_ID`, passed as `environment_id`.